**Q: Excel ran out of memory with several workbooks open while I was using Claude for M365. Fix?**

Open Excel in a new instance. Workbooks opened in the same instance share one Excel process, and the Claude for M365 pane in each workbook sends its commands to that process. It also helps to limit what is open at once. Close the files you are not working in, and when files are large, work in one file at a time. If you run 32-bit Excel, which is limited to 4 GB of memory on 64-bit Windows, use 64-bit Office for large workbooks.